An engineer on a customer support team logs the reason whenever Claude declines a request. His Python code uses the beta types of the Anthropic Python SDK and reads refusal fields straight from `stop_details`, assuming that the object always describes a refusal. He is about to upgrade and wants to know whether that assumption still holds.

It stopped holding in version 2.25.0, released on 2026-12-22. In that release, `stop_details` in the beta types became a union, meaning a value that can be one of several types. The release also added `schema_enforcement_failed` to the beta `stop_details` types. His logging code therefore has to check the type of `stop_details` first and read a refusal's fields only when the value is a refusal. The change was reported for the beta types, which are the ones his code uses.